Spend caps in Claude Enterprise are set in organization settings. That covers the organization ceiling (the monthly total), group caps (limits inherited by each member of a group) and per-member overrides (limits for one individual). These caps can be changed freely after they are first set, and each change applies from the point at which it is made.